`cumulative` and `incremental` are the two arrays inside `diffs`, an optional field of a `Variant` (one compared version) in a hillclimb/v2 `state.json`. `cumulative` compares vN with the baseline and is recomputed from snapshots. `incremental` compares vN with vN-1 and comes from `change.patch`.

```ts
diffs?: {
  incremental: [{ rel_path: string, unified_diff: string }],
  cumulative:  [{ rel_path: string, unified_diff: string }],
}
```

Any markdown in the variant's `change_rationale` renders above these diffs.